Noor maintains the onboarding script that registers her company's identity provider with Anthropic, and she wants its error handling to cover every failure that is peculiar to that call. The call is the Claude API's Create Federation Issuer endpoint, `POST /v1/organizations/federation_issuers`. It registers an OpenID Connect (OIDC) issuer that Anthropic will trust for workload identity federation in the organization.

Her list turns out to be short. The endpoint has a single error code of its own, `sandbox_egress_restricted`, and it arrives with HTTP status 403. The code is the value of `error.details.error_code` in the response body, so Noor adds one branch that checks for a 403 carrying that string.

She keeps a fallback branch too, because general HTTP errors remain possible. The call needs an OAuth access token with the `org:admin` scope, and Admin API keys are not accepted.